A crossword publisher wraps its whole "make me a themed puzzle" routine in a generic retry helper. Whenever the live feed from the Claude agent dies, the helper starts from the top and posts the same request.

That retry is the wrong shape for Claude Managed Agents (beta). In C#, the session's event stream can end or throw while the turn is still unfinished, and a stall appears as `TaskCanceledException`. Never send the user message a second time. Reconnect instead, then catch up:

```csharp
var events = client.Beta.Sessions.Events;
using var stream = await events.WithRawResponse.StreamStreaming(session.ID);
var status = (await client.Beta.Sessions.Retrieve(session.ID)).Status;
var history = (await events.List(session.ID)).Paginate();
```

Open the stream through `WithRawResponse`, because plain `StreamStreaming` doesn't connect until you start reading it. A stream delivers only later events, so the status and history supply what happened during the gap. They show whether the turn has ended or a call still awaits an answer.